Writing an interactive story app is Devon's side project, and he wants to compare `claude-fable-5` with `claude-fable-5-1` on the same opening chapter. His project still uses ClaudeForFoundationModels 0.1.4 from July, where neither model appears, and he assumes he will need two separate upgrades to get them.

A single upgrade is enough. Version 0.2.0 of ClaudeForFoundationModels, from the anthropics/ClaudeForFoundationModels repository, was released on 2026-09-09 and added both `claude-fable-5` and `claude-fable-5-1`. Devon should plan for the breaking change shipped in that same release: it adopted Xcode 27 beta 5 and started replaying assistant turns (the model's earlier replies) as the API sent them. Fable 5.2 was not part of 0.2.0; it was added later, in version 0.2.4 on 2026-12-21.